**Questions and answers on GC AI's multi-agent workflows and roadmap**

*What is GC AI?*

It is a Claude-powered platform for in-house legal teams, used by more than 1,500 companies according to the Claude customer case study about it.

*How can the platform divide up a legal task?*

GC AI's architecture now supports multi-agent workflows, in which specialized agents take different parts of one task and work in coordination. The case study lists three such parts: retrieving the relevant statutes, analyzing documents, and synthesizing the findings into structured legal analysis.

*What happens at GC AI when Claude improves?*

The company continues to build those advances into legal workflows that are deeper and more specialized. According to the case study, a horizontal AI tool (a general-purpose tool, as opposed to one made for legal work) cannot replicate them. The case study draws a related contrast when it describes the product: unlike general-purpose AI tools, GC AI can embed a legal department's institutional knowledge on approved positions, risk tolerance, preferred language and internal guidance into the workflows a team already uses.

*What does the company's leadership say comes next?*

Co-founder and CEO Cecilia Ziniti named two aims for the roadmap. One is "making the legal function operate at the speed of the business," and the other is "driving more agency across all a company's legal needs." In her account, pursuing them means "proactive legal operations and more strategic impact."

*What role do lawyers play in the platform's workflows?*

As the case study describes the process, lawyers review the output, check the reasoning and confirm the relevant legal sources before they finalize advice or documents.